Hand-editing three malformed cases in a pipeline-generated eval for a Claude API application repairs those three and nothing else. Whatever upstream fault produced them has probably produced related defects that nobody has spotted, and those siblings survive item-level patching or filtering. The lasting repair is to change the pipeline and produce the set again. Claude Platform's eval health checklist states this rule for generated cases as "fix the generator, not the filter."